A Docker Compose install of an old Claude Enterprise MCP tunnel marked "This is a beta tunnel" is stopped in two actions once members have moved to the replacement and the old connectors are removed. In the old install's directory, run:

```bash
docker compose down
```

Next, take that install's renewal job out of the host's schedule. Check the directory first, since a removal command run in the directory of `mcp-tunnel-3` acts on the new install.